Admin Activity logs need no setup: this Cloud Audit Logs type is always on for Claude Models on Google Cloud (Anthropic managed). It covers the encryption key routes and some other organization-level routes that the IAM permissions page doesn't list. An entry also appears when someone opens the Claude Console. These logs can miss what the person does in the Claude Console after that.